Luis operates the gateway that his company's developers sign in through. He pushed the sign-in details centrally, expecting them to reach every laptop, but machines that already carry a device-management profile don't use them when Claude Code signs in.

The cause is where Claude Code reads login keys. Remote settings are those delivered from claude.ai as server-managed settings or by a Claude apps gateway. On a machine with an MDM policy or managed settings file, Claude Code doesn't use a remote settings value of the gateway login keys for the gateway sign-in. It also ignores a remote settings value for `allowedAdminConsoleOrgUUIDs`.

This differs from `forceLoginOrgUUID`, where the remote value applies if the policy or file omits the key. Luis should put the gateway login keys and `allowedAdminConsoleOrgUUIDs` in the MDM policy or file, choosing the MDM policy on machines that have both.